**I went to pick up an old Claude Code conversation on my Max plan and got a warning about my usage limit. What's that about, and do I lose the old chat if I start over?**

That warning arrived in Claude Code 2.1.304 for Pro and Max plans. It appears when resuming an inactive conversation would use a noticeable share of your 5-hour usage limit.

Two choices are offered. You can resume the conversation anyway, or you can start a new one. Starting fresh does not cut you off from the earlier work, because Claude can look up the previous conversation if you refer to it in the new one.